Model gateway problems in self-hosted Claude Managed Agents sort into two patterns, each with its own suspects. When every turn fails, the candidates are a wrong gateway address, a bad credential, a gateway that refuses part of the request, or a gateway that refuses streamed calls while streaming is on. When only long replies fail, the cause depends on whether replies stream. With streaming, suspect buffering in the gateway. Without streaming, suspect read timeouts on the gateway and its proxies that are shorter than `limits.model_call_timeout` (20 minutes by default).